Batch creation with `client.messages().batches().create()` does not share the full retry behavior of other calls in the Anthropic Rust SDK, the beta client for the Claude API. The SDK normally retries connection errors, timeouts, 408, 409, 429 and 5xx responses. For this method and some other create methods, it retries in two cases only: after a 429 Too Many Requests, or when it can't connect. The narrower rule exists so that duplicate resources aren't created.